**Review comments on a Python pull request: "Bump SDK to 1.2.0, keep beta namespace"**

The service uses Agent Skills (folders of instructions, scripts and resources for Claude) through the Claude Skills API. The pull request upgrades to Python SDK 1.2.0, where `client.beta.skills` no longer sends the `skills-2025-10-02` header. This helper was left untouched:

```python
def skill_ref():  # BetaSkill for the beta Messages container
    return {
        "type": "custom",
        "skill_id": "skill_01AbCdEfGhIjKlMnOpQrStUv",
        "version": "1759178010641129",
    }
```

**Comment 1: the type name is stale.** In the beta Messages types of Python SDK 1.2.0 and later, a container Skill reference is a `BetaContainerSkill`. The fields `type`, `skill_id` and `version` are unchanged. `BetaSkill` now means the Skill resource itself, mirroring the non-beta pair `Skill` and `ContainerSkill`.

**Comment 2: replace the stored version.** The value is an epoch-microsecond string from the beta. Store the version's `id` or use `latest`. A Messages request accepts either, plus the catalog version for Anthropic Skills, which does not apply to this custom Skill. A pinned ID suits production:

```python
def skill_ref():  # BetaContainerSkill
    return {
        "type": "custom",
        "skill_id": "skill_01AbCdEfGhIjKlMnOpQrStUv",
        "version": "skver_01AbCdEfGhIjKlMnOpQrStUv",
    }
```

**Comment 3 (blocking): the teardown script.** It deletes Skills through `client.beta.skills` and treats a 400 error as "still has versions, skip." That refusal belonged to the beta. After this upgrade the same delete removes the Skill and every one of its versions in one call, as `client.skills` and `DELETE /v1/skills/{skill_id}` without the header also do. Please add an explicit check before the delete.